"Maria asked for ___." That is how the alert reads in a language school's team channel. The developer watches the Compliance API's Activity Feed for staff asking for connectors in claude.ai and can fill in the person, but the connector's name stays blank.

The event is `admin_request_created`, recorded when a member asks for a connector in claude.ai. Its actor is the member and its `request_type` is `enable_connector`, but it doesn't name the connector. The alert can treat the event as a trigger, then read `GET /v1/organizations/connector_requests` and each connector's `/requesters` list to find what Maria asked for.

Reading the feed takes `read:compliance_activities` or `read:org_audit`. The follow-up calls go to the Admin API's Connectors API, in beta for Claude Enterprise and unavailable with HIPAA readiness enabled. They need `anthropic-beta: ce-connectors-2026-09-16`, and a Compliance Access Key needs `read:compliance_org_data` with the Compliance API on.